**Q: We use our own CA with a Claude Enterprise MCP tunnel. I planned to swap the CA about a month before it expires. Enough lead time?**

A month is too late. With the **Your own CA** certificate option, replace the certificate authority (CA) more than 90 days before it expires. The expiry date is on the tunnel's page in claude.ai, so count back from it and set your own reminder. The page's built-in warning appears 30 days before the last valid connect token or CA expires, which comes too late for this option.

The server certificate is handled differently. Its expiry date is in your install of the tunnel stack, and a daily renewal signs a new certificate with the install's CA. Check in each install that this renewal runs.